A logistics firm has just signed for Claude Enterprise, and its IT director, Marisa, is deciding whom to send through training before the rollout. She has a help desk technician, a department champion and herself to pick from. The Claude Academy course "Deploying Claude Enterprise with Confidence" is written for the admin who leads or assists the rollout, specifically the Owner. The reason is practical: the five decisions it covers (Structure & Identity, Access, Governance, Spend and Visibility) are organization-wide settings that take Owner-level access. Every "you" in the lessons assumes the reader sits in that seat. Marisa should therefore have the person with Owner-level access take the course and assemble the rollout plan along the way.